**Are the advisor and the main model independent settings?**

*I've been assuming I can upgrade my Claude Managed Agents agent's model now and deal with its advisor next sprint. Any reason that wouldn't work?*

It works only if the two models remain compatible. In Claude Managed Agents (beta), the advisor is a second model that your agent consults, and the API checks the combination: once the update is applied, the agent's model and the advisor's model have to form a valid pair. If they don't, the request returns a 400 error.

Check the pairing before you send anything. When your current advisor pairs with the new model, you can leave it alone. When it doesn't, the advisor change can't wait for next sprint, because it has to go in the same update that sets the agent's new model.